Every reasoning panel in a legal research prototype comes up blank. The app calls the Claude API, and each response holds a thinking block (the content block for Claude's reasoning before its answer), yet the block's `thinking` field has no words in it. The developer suspects a parsing bug, but the likelier cause is a default. The `display` setting inside the `thinking` request parameter controls what those blocks show, and many Claude models default to `"omitted"`. That value returns thinking blocks with a signature and no text. To get readable text for the panel, add this field to the `thinking` object of the request:

```json
"display": "summarized"
```

The default depends on the model, so setting it explicitly avoids the guesswork. On Claude Opus 5.6 and Claude Sonnet 5.6, an empty block can still come back with `"summarized"` set.